The `catalysts` command, part of the equity-research plugin in Anthropic's anthropics/financial-services repository, works by directing Claude to a skill. The body of its file, `catalysts.md`, opens with this instruction:

```markdown
Load the `catalyst-calendar` skill to build or review upcoming catalysts across the coverage universe.
```

Claude is therefore told to bring in `catalyst-calendar` and use it either to build the set of upcoming catalysts or to review it, with the coverage universe as the scope.